**Stopping CloudWatch from keeping Claude apps gateway logs forever**

With no retention policy, the CloudWatch log group for Claude apps gateway on ECS Fargate never expires its logs. In the worked AWS example for this Claude Code gateway, that group is `/ecs/claude-gateway`, and it collects the gateway's stderr: audit events plus operational logs. The example limits storage to 90 days, a number that should be changed to match your own audit retention policy. Retention is applied after the group exists, in its own call to `put-retention-policy`:

```bash
aws logs put-retention-policy --log-group-name /ecs/claude-gateway \
  --retention-in-days 90
```